The PowerShell tool for Windows was added to Claude Code in version 2.1.84 as an opt-in preview. That release also improved detection of dangerous removals of Windows drive roots, such as `C:\` and `C:\Windows`. The next version, Claude Code 2.1.85, improved PowerShell dangerous command detection. The 2.1.84 changelog entry points to https://code.claude.com/docs/en/tools-reference#powershell-tool for more on the tool.